The sandboxed container that runs Agent Skills on the Claude API has two restrictions: no network access and no runtime package installation. Agent Skills are packages of instructions, scripts and resources for Claude, and on the API they run in the code execution tool's container. A script bundled in a Skill therefore cannot reach the network or install a package while it runs there.